**Our identity provider only returns an id_token on refresh if `openid` is requested again. Can the Claude apps gateway handle that? We're on Bedrock, if it matters.**

It can. Claude Code 2.1.260 added `oidc.scope_on_refresh` to the Claude apps gateway for exactly that kind of identity provider (IdP), one that hands back an id_token on refresh only when asked for `openid` once more.

Being on Amazon Bedrock matters for a separate change in that release. The gateway began counting the input tokens of an aborted request with AWS's free CountTokens API, replacing the one-token request it had used before. Grant the `bedrock:CountTokens` permission for this.